**We're linking one AWS account and one Azure subscription. Both keep saying "Couldn't verify access", and none of the portal's suggested causes apply. What's left?**

Each cloud has one more thing to check beyond the causes that Anthropic's Verification Portal lists.

On AWS, ask your AWS admins whether a resource control policy stops principals outside your AWS organization from assuming roles.

On Microsoft Azure, find out whether someone gave Anthropic's app the Reader role in another way, for example in the Azure portal. If so, delete that role assignment. Afterward, a subscription owner needs to run the second of the Verification Portal's two commands again. You can click **Back to instructions** to see the setup once more.